**Session and notification flags in MCP Inspector load testing**

`--load-connections` is the MCP Inspector load-testing flag for multiple sessions. `--load-churn` and `--load-churn-calls` belong to session churn. The three flags `--load-subscribe`, `--load-subscribers` and `--load-subscribe-wait` cover notification fan-out. As with every `--load-*` flag, these require `--load`, the flag that makes the Inspector load-test a tool instead of calling it a single time.